**Q: Are the draft supplier emails tucked into the collapsible detail on the bid comparison page?**

No. Claude for Manufacturing's `supplier-quote-request` skill shows them expanded and never inside a collapsed section. Each supplier gets one card, which carries the supplier, the recipient, the subject, the full body of the email, and its HELD or SENDABLE status as defined in the skill's `supplier-loop.md`. When no recipient is on file, the card reads `[recipient: not on file]` in that place. These are drafts and have not been sent. They form the fourth part of the page, after the comparison table.